Reading her agent's logs, an operations manager at a shoe retailer notices the same order being fetched twice and a long run of help-center searches. Her prompt tells the model to check everything twice and be as thorough as possible. Anthropic saw this pattern on its customer support benchmark, reported in "Reducing cost and improving performance with Claude Platform." With Opus 5, the verification ritual "verify twice" used unnecessary tokens by duplicating the order lookup on every refund. The emphasis booster "be maximally thorough" became dozens of unneeded knowledge-base searches. Anthropic says frontier models often take verification instructions literally, and that emphasis can lead to verbosity and extra tool calls. To find and remove such phrases, she can run this in Claude Code against her prompts:

```
/claude-api prompt-audit
```